A developer at a sailing school is turning setup instructions into a script for the boat-booking tool. Seeing a final step labeled "clean up," he prepares to run it right after the test passes, as he would for temporary files.

For a Claude Enterprise MCP tunnel, clean-up means removing the tunnel itself. Do that only when you don't need the tunnel anymore. Staff still plan to use the booking MCP server from claude.ai, so the script should end at verification, when the `mcp-proxy` log shows `request completed` with `200` or `202`.

Tidying a Helm install calls for similar care. Keep the `tunnel-connect` Secret, and keep `tunnel-ca` or `tunnel-tls` while `values.yaml` names it. With a setup token or your own CA, also keep the `mcp-tunnel` Secret. Removal belongs on the checklist for the day the school retires the tunnel.